Apps installed with "Install as app," Anthropic's beta feature for turning Claude artifacts into Mac and Windows apps, have two conditions for opening. The user needs to be online, and the user needs to be signed in to Claude. Both apply even though the installed app has its own icon and opens in its own window instead of inside Claude.